A report of each Claude Enterprise member's spend against their limit needs three values per row from the Spend Limits API: `scope.user_id`, `period_to_date_spend` and `amount`. In Python, check that `scope.type` is `"user"` first, and use `amount or "unlimited"` because a null amount means no limit. With an Enterprise Admin API key in `ANTHROPIC_API_KEY`:

```python
client = anthropic.Anthropic()

for row in client.beta.organization.spend_limits.effective.list(limit=20):
    if row.scope.type == "user":
        amount = row.amount or "unlimited"
        print(row.scope.user_id, row.period_to_date_spend, amount)
```

The rows come from the Python SDK's `effective.list` method, in its `beta` namespace.